**Postmortem: a support assistant that forgot its latest three messages**

*System.* The assistant is a Python service on the Claude API that uses `claude-opus-5-6`. It had recently adopted background compaction, also known as async compaction (beta, header `compact-2026-09-04`). Compaction asks Claude to summarize a conversation into a compaction block that stands in for older messages. In the background form, the service goes on sending turns with the full history while Claude writes that summary. The regular compaction loop would pause until the response came back.

*First fault.* The swap code had been carried over from the regular loop, where the returned message replaces the entire history. In one session the compaction request held messages 1–5, and messages 6–8 were appended before the response arrived. The old code discarded all eight messages, although the summary covered only five. The correct history was the compaction block followed by messages 6, 7 and 8.

*First fix.* The service now records the message count as `sent` when it submits the request, and it replaces only that many messages, counted from the front. It does so only when a summary was actually produced:

```python
if summary.stop_reason == "compaction":
    history[:sent] = [{"role": "assistant", "content": summary.content}]
```

*Second fault.* Some sessions ended while a compaction request was still running. The service saved the history at once, and the summary that arrived afterwards was lost.

*Second fix.* After the conversation loop, the service waits on the future named `pending` and swaps before it saves or continues. Here `swap_in` is a function that wraps the check above, and `executor` is the thread pool that ran the request:

```python
if pending is not None:
    swap_in(history, pending.result(), sent)
executor.shutdown()
```